100 kB and 10,000 are the two numbers that bound persistent agent memory in Claude Managed Agents. The first, equal to about 25k tokens, is the most that one document can hold. The second is the maximum count of documents in one collection. A document here is a memory and the collection is a memory store, a beta feature. Split content into numerous small, focused files and avoid piling it into a handful of big ones.